# Two identical identifiers in the Claude Tag Detach Bundle response

After a Claude Tag Bundle is detached through the Claude API's beta Detach Bundle endpoint, the Bundle Target's former identifier shows up twice in the returned `BetaClaudeTagDeletedBundleTarget` object. The two copies never differ, so switching from one to the other changes nothing about the value read. Code should use `bundle_target_id`, because the other copy, the field named `id`, is deprecated.